`/claude-api build-eval` supplies what a Claude API project needs before any latency change can be called a win: an eval that shows whether output quality held. `/claude-api latency-optimize` notes a missing eval once and offers this subcommand once. Without the eval, a developer still gets a profile of where time goes, a list of options and proposed diffs. What is withheld is any claim that a change is safe or a win, and seconds are quoted as a gain only if they were measured.